After his Claude Enterprise admin made new conversations reset to the company's default model, an event planner notices that chats in his long-running "Spring conference" project still open on the model he picked months ago.

Projects keep their own model selection. Claude remembers the model each user last picked in each project, and Always start with the default model and effort level doesn't override that choice in existing chat projects. With the setting on, the behavior splits three ways:

- A new project starts on the default model.
- An existing chat project starts on the model that user last selected in it.
- A new Cowork task in a project starts on the default model.

To chat on the default model in the conference project, the planner selects it there himself, and it becomes his remembered choice for that project.